Keeping a brand's voice fixed while letting its tone shift with the situation is the core mental model behind brand voice enforcement in Tribe AI's Brand Voice plugin for Claude Cowork. The idea is worded as "voice is constant, tone flexes by context." It is written down in voice-constant-tone-flexes.md, a reference file of the plugin's brand-voice-enforcement skill, published in the anthropics/knowledge-work-plugins repository.